**Timeline: from golden dataset to go-live in Anthropic's agent playbook**

On December 7, 2026, Abby Sticha published the 13-step process Anthropic's forward deployed engineers use to move an enterprise agent into production. Steps 07 to 11 run as follows, with some overlap in practice.

**Step 07, create the evals.** The team assembles a golden dataset of real cases, each holding the inputs the agent sees and the outputs the work should produce. The agent is measured against it.

**Step 08, hillclimb.** Agent instructions are refined iteratively until benchmark performance meets the acceptance criteria. A typical iteration runs the full set (ideally several trials per case), reads the traces, clusters the failures and patches the system prompt, tools or skills. A full rerun then confirms improvement without regressions.

**Step 09, set up production.** Once the agent clears the bar on the golden dataset, the build team deploys the MCP servers, containers and runtime, and repoints tools at production systems of record using production credentials. It integrates surrounding systems, implements the trigger workflow, deploys the agent UI, and puts in place the agreed identity, access controls and entitlements. A recommended smoke test confirms that the agent reaches every tool and can complete a case.

**Step 10, production shadow mode.** The agent handles live cases beside the current process, and nobody acts on its outputs. Subject matter experts grade both on one rubric, and agent errors join the golden dataset for further hillclimbing. This step builds confidence, measures cost and latency, and exposes integration problems that test environments never show.

**Step 11, sign-off.** The decision should be close to mechanical, because criteria were agreed in Phase 2 and evidence gathered in Phase 3. The team records go/no-go with the evidence and finalizes sign-off from the business sponsor and any required governance stakeholders.